**Quick check: once a Zoom webinar exists, I fetch, edit and remove it through one path and only change the HTTP method, correct?**

Correct. In the Zoom REST API, as documented by the webinars reference in the partner-built Zoom plugin (anthropics/knowledge-work-plugins repository), an existing webinar is addressed at `/webinars/{webinarId}`, where the placeholder is the webinar's ID. `GET` retrieves the webinar, `PATCH` updates it and `DELETE` deletes it:

```bash
GET /webinars/{webinarId}
PATCH /webinars/{webinarId}
DELETE /webinars/{webinarId}
```

Creation is the exception, since it uses a different path, `POST /users/{userId}/webinars`.